**Caching, effort, model choice and budgets side by side**

Four Claude Platform cost controls each do a distinct job.

- Prompt caching reduces spend and leaves quality unchanged.
- Effort gives up intelligence for latency and cost, within a single model.
- Model choice weighs capability, speed and cost across the Claude family.
- A session budget sets a hard dollar cap on a Claude Managed Agents session.

Only the first is a free win; Anthropic classes the other three as tradeoffs, which exchange cost for intelligence.